# Design note: displaying null in an Inference hooks settings dashboard

This dashboard renders `inference_hooks_config_updated` activities from the Compliance API (`GET /v1/compliance/activities`). Inference hooks send Claude requests to an organization's endpoint and apply its verdict. Null carries different meanings across fields, so each group gets its own rule.

**`rbac_inclusion_enabled`: null displays as "off".** Either nothing has been saved or the organization lacks the setting. When true, hooks apply only to members whose role grants the Inference hooks inspection permission, and the dashboard lists what bypasses the endpoint: members without the permission, requests with no member behind them such as API-key requests, and Claude in Slack conversations. A footnote explains who holds the permission. It must be added to a custom role. "Capability access" set to "All capabilities" or "All generally available" does not grant it, and built-in roles such as User, Admin or Owner never carry it.

**`validate_tool_calls`: null displays as "not validated".** This covers a configuration with nothing saved, for instance one created before the setting became available, and an organization that does not have the setting yet. The default of on applies only to configurations created once the setting is available. When on, tool calls requested by the model reach the endpoint before running and receive the same verdict handling as prompts.

**File fields: null displays as "not reported".** The group holds `validate_file_uploads` (uploads validated or not), `send_file_content` (content in addition to metadata), `file_upload_max_bytes` (limit in bytes) and `file_upload_verdict_timeout_ms` (an upload's wait in milliseconds). On a save, each is null or absent if the save omitted it and the organization does not have it available. On the record written when Inference hooks was turned on, which sets `enabled` to false, each is null or absent unless file validation was on.